**Getting an exact number of teammates**

Left to itself, Claude sizes an experimental Claude Code agent team according to the task you describe. When you want a particular headcount, say four teammate sessions all on Sonnet for a parallel refactor, write the number and the model into the request you give the lead session. That request is the spawn prompt:

```text
Spawn 4 teammates to refactor these modules in parallel. Use Sonnet for
each teammate.
```